A developer of an astronomy-club newsletter agent prefers a graphical view of his run. He would like to choose the browser window himself instead of having one pop up.

The `ant` CLI (version 1.32.0 or later) handles this for a Claude Managed Agents session:

```bash
ant beta:sessions connect sesn_011CZkZAtmR3yMPDzynEDxu7 --web --no-browser
```

`--web` serves the Claude Console's session viewer from a local server on `127.0.0.1` and prints its URL; `--no-browser` skips opening a browser. He must open the URL on the same machine, since the server accepts no connections from other machines, and the URL can be opened once, within 2 minutes of being printed.

The page talks only to the local `ant` process, which makes the API requests, so his credentials never leave the CLI. The server stays up until he presses Ctrl+C.